**Q: Of everything in the law-student plugin's list of capabilities, which one does it recommend trying first, and why that one?**

Its suggestion is the case brief. At the end of the capability list that the cold-start-interview skill offers after setup, the law-student plugin in Anthropic's claude-for-legal repository recommends running this command on the next case you have to read:

```
/law-student:case-brief
```

The stated reason is that "it'll tell you whether the brief format matches how you actually study." The command briefs a case in your own format, so using it on real assigned reading tests that match. The same message gives an alternative: tell Claude what's on your plate and it will pick a first task.